`retry-after` is the header to read when the Compliance API returns 429 Too Many Requests. Its value is a number of seconds. Wait that long, then retry. During pagination there is one more rule: do not advance the cursor, the marker of the client's position in the results. The retry is made with the cursor left where it was when the 429 arrived.